The step that starts the sandboxes is destructive in a database restore of self-hosted Claude Managed Agents. It permanently deletes the `/workspace` files of every session created since the backup. Turning idle cleanup off does not protect those files from this step. Any workspace content from those newer sessions that you want to keep has to be saved first, as one `.tar` file per session.